Pointing the example APIs of anthropics/commerce-agents at a gateway takes two exported environment variables, `ANTHROPIC_AUTH_TOKEN` and `ANTHROPIC_BASE_URL`. They take effect because the `AsyncAnthropic` client reads both from the environment, along with `ANTHROPIC_API_KEY`. That is the client `ShoppingAgent` and `MerchantAgent` build for themselves whenever a deployment leaves out their optional `client` argument.

```bash
export ANTHROPIC_AUTH_TOKEN="your-token"
export ANTHROPIC_BASE_URL="https://llm-gateway.internal.example"
```